**`archive` and `delete` across Managed Agents resources**

`archive` is the only removal method on agents and on session threads in the Claude Managed Agents (beta) SDK; neither has `delete`. In Python and TypeScript, agents offer `create`, `retrieve`, `update`, `list` and `archive`, and session threads offer `list`, `retrieve` and `archive`. Archiving an agent is permanent: it becomes read-only, new sessions cannot reference it, and no unarchive exists. Environments, sessions, vaults, credentials and memory stores have `delete` and `archive`, plus `create`, `retrieve`, `update` and `list`.

```python
# Python
client.beta.agents.archive            # no delete
client.beta.sessions.threads.archive  # no delete
client.beta.vaults.delete
client.beta.vaults.archive
```